A saving of 160 credits on a single segment comes from asking Seedance 2.0 for 11 seconds (440 credits) where rounding would have given 15 seconds (600 credits), at 1080p reference-to-video rates. Across a 3-segment ad whose segments average 12 seconds, avoiding the round-up to 15 keeps roughly 360 credits per video. The QuickDesign skill, in the quickdesign plugin of anthropics/claude-plugins-community, uses these two figures to make its case that picking the tightest duration that fits the script is worth real credit.